**A parser that expected a list of second-factor methods**

Tomasz is writing typed models for login events from Anthropic's Compliance API. He guessed that the multi-factor field on a successful login would name an authenticator app or hardware key, and he wrote an enum of such values. Nothing in his data matches it.

The activity in question is `sso_login_succeeded`, which `GET /v1/compliance/activities` returns when a user successfully signs in with single sign-on (SSO). Its `mfa_method` field takes only two string values, `"not_used"` and `"unspecified"`. The field is also optional and nullable, so it can be missing from the object or set to `null`.

His model therefore needs to cover four cases:

```
mfa_method: "not_used" | "unspecified" | null | (absent)
```

Tomasz drops his guessed values and marks the field as not required.